**The Expo connector for Claude: purpose and testing devices**

The Expo connector appears on the Claude marketplace with an "Add to Claude" option. Its listing describes four jobs: developing, verifying, deploying and monitoring mobile apps, along with the software around them, using Expo.

Verification and deployment both depend on machines, and the listing says the connector supplies them to an agent as on-demand cloud compute. Two kinds of resource are named. The first is test devices, meaning iOS simulators and Android emulators on which an app can run. The second is build machines, which produce release builds.

The feature called Devices covers the first kind. An agent starts an iOS simulator or an Android emulator and then works with the app much as a person checking it would: it taps, types, scrolls and takes screenshots. Five tools share the `automation_` prefix:

- `automation_find_view`
- `automation_scroll`
- `automation_take_screenshot`
- `automation_tap`
- `automation_type`

Four of the five names correspond directly to the four actions in the feature description, which are scrolling, taking a screenshot, tapping and typing. The fifth is `automation_find_view`.

For the development side of the work, the connector has a Docs feature. It lets the agent search the latest Expo documentation and read it, so a question about Expo that comes up while writing or checking an app can be looked up through the same connector that runs the test devices.